Five `curl` calls per question is the budget that Anthropic's sample trip-planning agent, stored with model `claude-sonnet-5`, sets for itself. Those calls run in its sandbox, reach only allowed hosts, and carry keys it cannot read; a park lookup with `/parks?q=...` comes first, and the plan is built from the API responses. A status line reads "thinking..." as soon as reasoning starts, thanks to the `agent.thinking` preview, since the buffered event would arrive only once thinking is over. This flow is described in the README of the road trip planner quickstart in anthropics/claude-quickstarts.